A web search, web fetch, shell command, or call to an MCP tool its server marks read-only may bypass your `canUseTool` approval callback while Claude is planning. In the Claude Agent SDK, Claude Code can send such a call to auto mode's classifier, provided auto mode is available and no allow rule has approved it. This is the classifier review in `plan` mode. Once that review is off, the callback receives web searches and read-only MCP calls that no allow rule approves.